`There's an issue with the selected model` is a message that users of the Claude Code CLI may see when working through Microsoft Foundry. One possible meaning is that the model name sent by Claude Code doesn't match a deployment in the Microsoft Foundry resource, where a deployment is a named Claude model created in that resource. If that is the cause, either set or pin the model to an existing deployment's name, or create the missing deployment.